Kenji supports a newsroom's tooling and has decided that a site currently blocked for the editorial team should be allowed instead. His scripts refer to the existing rule by its ID, so he would rather edit it than replace it.

The beta Claude Tag organization API offers Update Bundle Domain for this. A Bundle Domain is a Bundle's rule that allows or blocks requests, and changing one keeps its identifier:

```
POST /v1/organizations/claude_tag/bundles/{bundle_id}/domains/{domain_id}
```

The update is partial. Any field left out stays unchanged, and the same holds for fields inside `match`. One kind of edit carries an extra requirement: a change of `action` must also send `ports`, `methods`, and `path_patterns`. When Kenji changes `action`, his request includes all three of those fields along with the new value.